Sixty-four characters is the longest label an Agent Skill can carry, and the character set is narrow: lowercase letters, numbers and hyphens, so spaces, underscores and capitals are out. An author tempted to put a vendor word in the label has one more rule to follow, since `anthropic` and `claude` are reserved words that it cannot contain. XML tags are also prohibited. These limits apply to the required `name` field in the YAML frontmatter of the Skill's `SKILL.md` file, where a value like this is valid:

```yaml
name: sales-report-2
```